**One-paragraph summary, supported findings, numbered recommendations**

An executive summary held to one paragraph, key findings that each carry supporting data, and a numbered list of specific actionable recommendations: a sample report in an Agent Skill on Claude Platform pins down all three. The line that makes them binding for Claude is "ALWAYS use this exact template structure," placed just above the template. Authors choose that wording when requirements are strict, as with data formats or API responses. It is the template pattern at its strict setting.